**`gen_ai.conversation.id` on Anthropic SDK request spans**

`gen_ai.conversation.id` is a string attribute of every OpenTelemetry span that the Anthropic SDK emits for a request, including `anthropic.messages.create`, `anthropic.messages.count_tokens`, and `anthropic.messages.batches.<method>`. It holds the ID passed with the `conversation_id` option, which some languages spell differently:

```text
TypeScript, Java, PHP: conversationId
C#:                    ConversationId
Go:                    option.WithOpenTelemetryConversationID()
```

Without the option, the value is the ID of the session thread that the span belongs to. A span with neither the option nor a thread omits the attribute.